Who pays for a Claude API call made on behalf of a linked customer is settled request by request, and linking does not fix the answer for all later calls. The operator decides each time between the customer and itself. Organizations that Anthropic has limited to billing customers lack that choice, as they have to bill the customer. This per-request choice of payer is how Linked billing works in the Claude Platform OAuth beta.